Ordering tripped up the developer of a ferry timetable assistant. Her backend answers the agent's tide lookup and, along with the answer, sends a fresh instruction: "Use the figures above to flag risky crossings." She assumed that the agent would always see the figures first.

Claude Managed Agents (beta, header `managed-agents-2026-04-01`) gives no such assurance in sessions with async tools. The agent's script makes the call, and the agent later reads that script's output. A `system.message` event sent with the call's result can take effect before the agent has read the output. An instruction that points at "the figures above" may then apply while the agent hasn't seen them. Wording that holds at either moment avoids the problem, such as "Flag crossings as risky whenever tide data shows low water at departure."